Downstream Express handlers in a Zoom integration can use the token info and scope list that a scope check already obtained. Once all required scopes are found on the token, those values are attached to the request before control passes on:

```javascript
req.zoomToken = tokenInfo;
req.zoomScopes = tokenScopes;
next();
```

In this snippet `tokenInfo` is the token information and `tokenScopes` is the array of scopes split from it. This is the success path of `requireScopes`, an example middleware in the Authorization Patterns reference of the partner-built Zoom plugin for Claude.